Yesterday's tree size was larger than today's, according to a failed Access Transparency check at a gardening-advice chatbot company, and the developer starts hunting for screenshots to prove it.

The proof is already in the output. When the log shrank, or cannot prove it extends the saved checkpoint, `axt-verify` exits with status `1` and prints both checkpoints and the proof, so the evidence stands on its own. A checkpoint is the signed statement committing to all entries in the transparency log, which is in beta.

Other checkpoint problems also give status `1`: a wrong origin line, a missing valid signature from any key built into the release, a malformed signed note (a root hash that is not 32 bytes, for example), or two signed checkpoints for one tree size with different root hashes. For the shrunken log, the developer keeps the state file and output and reports to Anthropic support or the account representative.